# Worked example: attributing one day in a Slack channel

A Claude Enterprise organization runs Claude Tag, Claude in Slack, in a product channel. An admin groups the Usage and Cost Analytics API's beta cost endpoint by `claude_tag_user_id` and traces where each piece of the day's channel spend went. Each piece goes to at most one Slack user.

**A shared thread.** Priya asks Claude a question, and Tom follows up with his own in the same thread. The reply to Priya counts toward Priya and the reply to Tom counts toward Tom, because requested work follows the message Claude was responding to.

**Unprompted work on a message.** In another thread, Claude picks up work on its own by acting on a message from Lena. Lena receives that spend. Had Claude acted on no member's message, it would have gone to whoever mentioned Claude into the thread, and with no such mention, to the thread's starter.

**Two scheduled routines.** Tom set up the first, so its spend is his. The second routine's creator can't be identified, so its spend joins the row where `claude_tag_user_id` is null.

**Work with no person behind it.** The channel session's own work, called `monitoring` spend, goes to the null row. So does work Claude starts on its own in a thread that a bot opened, called `proactive` spend. The same applies to threads started by Claude or another app.

Adding the rows for Priya, Tom and Lena gives less than the Claude Tag total, since the null row holds spend that belongs to none of them.